Storage on a small startup's build server keeps shrinking, even though every agent session there finished and its container exited. The administrator traces the space to Docker volumes with names matching `shs-ws-*` and `shs-mem-ws-*`.

These come from the self-hosted sandbox demos in anthropics/claude-quickstarts, which run Managed Agents sessions on the team's own machine. The volumes hold each session's `/workspace` directory. The containers are short-lived, but the demos' runbook notes that the per-session `/workspace` volumes are never removed automatically, so they accumulate and can fill the disk.

Cleanup is a manual job. He identifies the volumes that belong to dead sessions and deletes those with `docker volume rm`. The runbook's instruction covers only the dead sessions' volumes.